**Which tool settings did Claude Sonnet 5.5 refuse, and on which platforms?**

*I maintain a wrapper library and want to warn users before their request fails. We target the Claude API and Google Cloud.*

Two setups deserve a warning, both dating from the September 28, 2026 launch of `claude-sonnet-5-5`. The first is forced tool use, meaning a `tool_choice` of type `any` or `tool`. Either type returned a 400 error on Claude Sonnet 5.5. The second is the earlier computer use tool, `computer_20251124`, which was not accepted on the Claude API and on Claude Models on Google Cloud (Google managed). Both of your targets fall under that restriction. Each setup was listed among the ways that Claude Sonnet 5 code could break on Claude Sonnet 5.5.